**Code-completion tools and autonomous agents: Scott Wu's comparison**

Scott Wu, CEO of Cognition, the company that makes the AI software engineer Devin, told Anthropic in a customer Q&A that "the bar for an autonomous agent is fundamentally different from the bar for a code-completion tool." His argument sets out what an autonomous agent must handle.

| Demand on the agent | Wu's account |
|---|---|
| Starting correctly | Users systematically under-specify tasks and hold context that the agent lacks. The agent must clarify, ask the right questions back, and infer intent. |
| Cost of a bad start | A wrong starting point sends the entire trajectory, the agent's path through the task, off course. |
| Staying on task | The agent has to remain focused over long horizons without drifting. |
| Measure of success | A well-scoped ticket comes in, the agent ships it, and the PR (pull request) gets merged. Wu called this the bar customers hold Cognition to. |

Drift accounts for a lot of Cognition's engineering effort, according to Wu. The company calls this work trajectory monitoring: detecting when an agent is going off track and steering it back. Before today's frontier models, he said, the primary failure mode was consistency. Some trajectories worked, but output quality degraded over long contexts, variance was high, and agents were not reliable enough to be trusted autonomously.

Wu also observed that many models, given enough time, get confused or forget what they were doing. Speaking of the Claude family generally, he said that "Claude models have been ahead of the curve at being able to follow through and consistently work on a longer-running task."